Kwame builds the backend service that a mobile app and a partner's website both call for order data. He is unsure how to check the pricing rules, the web requests and the promises made to those callers.

For API endpoints, the testing-strategy skill in Anthropic's Engineering plugin recommends three kinds of test, each matched to one concern. Unit tests cover the business logic, which in Kwame's case means the pricing rules. Integration tests cover the HTTP layer, where requests arrive and responses go out. Contract tests are for consumers, here the mobile app and the partner's site that depend on the API. The skill organizes its advice by component type, and API endpoints are one of four types, alongside data pipelines, frontend and infrastructure. Kwame can ask Claude for a "test strategy for" his orders API, one of the skill's trigger phrases.